Halfway through an afternoon of editing, a video producer has a web tool open in Claude Desktop's built-in browser. The tool tries to connect to a helper program running on his own laptop, and a question appears asking whether that should be allowed. He had not seen it before and wants to know why it showed up.

The prompt is how the browser handles local access. In Claude Desktop's built-in browser, the first time an HTTPS site tries to reach an app on the user's computer or a device on their network, the browser asks, and the user decides whether to allow it. His helper program counts as an app on his computer, and this was the site's first attempt to reach it. His answer is then kept in that site's Local network access setting in the browser's menu.